Planning with one model and executing with another is how many engineers at one security company split their daily agent-based coding: Claude Fable does the planning and Claude Opus carries out the execution. Code review and code security are further uses of Claude on that team, and the Claude Agent SDK underlies some of the company's agents. The company is Doppel, which stops phishing and other social engineering attacks, and this account comes from Anthropic's Doppel case study.